**No double execution after a Claude Code mod guard fails**

Suppose a mod's guard lets a Bash command through with `next` and then times out. Calling `next(e)` again might look like it would run the command twice, but inside the guard's `.catch` error handler Claude Code returns the result from the first call, and that is what Claude reads. Had the guard thrown or timed out earlier, before calling `next`, the handler could return a `deny` instead, so the command never runs and Claude sees the denial text. In both cases the handler receives the original `tool.call` event.